**Hi all, first agent project. My Claude-based refactoring bot loops through tools for ages, and I worry it has no natural finish line. Is there a pattern for winding it down nicely?**

There is, built on threshold compaction in the Claude Messages API (beta `compact-2026-01-12`), which summarizes older context when input tokens reach a trigger you set. Your concern is reasonable: long tasks with many tool-use iterations can grow total token consumption significantly.

Set `pause_after_compaction` to true on the `compact_20260112` edit, so the API pauses after generating each summary and returns the `compaction` stop reason. Keep a counter of those pauses in your own code. The count times the trigger threshold estimates cumulative usage. Once the estimate reaches the total budget you chose, add a user message asking the model to wrap up, and the task concludes gracefully.